**Choosing between stable and beta file calls in an Anthropic SDK**

Whether a file feature is still in beta decides which SDK entry point to use with the Claude API's Files API. Normal use goes through the stable namespace: `client.files` for Python, TypeScript and Ruby, `client.Files` for C# and Go, `client.files()` for Java and Rust, and `$client->files` for PHP. A feature that is in beta needs the beta namespace instead, written for the same language groups as `client.beta.files`, `client.Beta.Files`, `client.beta().files()` and `$client->beta->files`.